A law student who holds several of a professor's old exams and wants to know what the next one will probably stress can have Claude look for patterns across them. The patterns of interest are how subjects are weighted, which issue-spotting traps keep returning, which kinds of hypothetical the professor favors, and how policy balances against doctrine. In Anthropic's claude-for-legal repository on GitHub, this job belongs to the exam-forecast skill of the law-student plugin. It is called by name, followed by the class and either the shared exams or their paths:

```
/law-student:exam-forecast
```